`timeout` is an option of `createSdkMcpServer()`, which creates an in-process MCP server, and it requires TypeScript Agent SDK v0.3.248 or later. It sets the timeout in milliseconds for that server's tool calls, and Claude Code applies it to the server in place of `MCP_TOOL_TIMEOUT`. The value must be a whole number of at least 1000; Claude Code ignores other values.

```typescript
const server = createSdkMcpServer({
  name: "search-server",
  tools: [searchTool], // created with tool()
  timeout: 30000,
});
```